`print_usage` and `extra_models` are two `Config` fields in the computer-use-best-practices demo of anthropics/claude-quickstarts. With `print_usage`, which defaults to `true`, every turn prints a `[usage]` line showing token counts and cache efficiency. `extra_models` defaults to the empty tuple `()` and lists additional model IDs that the `--model` flag accepts, such as older or beta models missing from the built-in enum. In a TOML config file, with a placeholder ID, it looks like this:

```toml
extra_models = ["some-beta-model"]
```